**Blocking a website for the remainder of one session**

Halfway through a research task, a developer may decide that one website should be off limits for this session, or that another should be permitted. Claude Managed Agents (beta) supports this through an update to the session's tools, accepted while the session is `idle` and no workflow run is open. The change lasts until the session ends and is not written back to the agent. The settings involved are the domain filters `blocked_domains` and `allowed_domains`.